**Q: I'd like to try a different system prompt on one Claude Managed Agents run as an experiment. Will I have to edit the shared agent and then undo the edit?**

You can leave the shared agent alone. When you call `client.beta.sessions.create` in the Python SDK, pass the `agent_with_overrides` form of the `agent` argument. It lets that session override the system prompt, and it works for the model and the tools as well.

The override ends with the session it was given to. `model`, `system` and `tools` are properties of the agent object, so a later session that references the agent by ID gets the agent's own settings. An override still needs an existing agent underneath it, which means `client.beta.agents.create()` has to have run first.